Evidence in a grades 3–5 science lesson can come from a lab, from analyzing data or from analyzing a scientific text. Whichever form is used, the plan makes clear which science and engineering practice (SEP) students are carrying out: planning an investigation, analyzing data, or building an explanation from a text. Data recording is structured, and at least three look-fors spell out particular student behaviors and teacher moves. These are the requirements for the Investigation phase in the science reference of `k12-lesson-plan-creation`, a skill in Anthropic's k12-teacher-skills repository.